**Q: Give me the short checklist for retiring a setup token on a Claude Enterprise MCP tunnel.**

Do these three steps once for each token:

1. If the token isn't revoked yet, ask an Owner to revoke it under **Setup tokens** on the tunnel's page.
2. Print the certificate authority (CA) fingerprint of each install of the tunnel.
3. Ask the Owner to compare those fingerprints with **Certificates** on the tunnel's page.

The last two steps aren't optional extras. A setup token's holder can add a CA to the tunnel, and revoking the token doesn't remove a CA that it added, so the comparison is how you find one. If no setup token was ever created for the tunnel, skip all three steps.